Backstage is Spotify's homegrown internal developer portal (IDP). Spotify relies on it to standardize how software components are built and to ensure that each has clear ownership, which makes the engineering environment more consistent and predictable for developers and tools alike. The company's codebase spans thousands of repositories that need constant upkeep, including language modernization, framework upgrades, dependency updates and configuration changes. Anthropic's Spotify case study sums up why Backstage matters for automation: "You can't safely automate what you don't understand."